**Making an organization's setting a ceiling with a managed mod**

An organization may want one of its Claude Code settings to act as a ceiling. A managed mod can do this, since one kind of mod hook is now handed every settings layer and is allowed to rewrite the settings produced when the layers are merged. Seeing the layers and changing the merged result are both done in hooks for this event:

```
settings.read
```